A contractor doing quality checks for a car-rental booking service has been asked to try registering through the company's Claude connector. She has her own Claude account, and the lead engineer wonders how to get her to the trial screen without lending her his login.

Sign-up from your connector, which belongs to the Signing in with Claude beta, has a test page with a link that can be copied. First the engineer deploys his changes to the authorization server that the listing uses. Then, in the Claude Console, he opens the **Settings** tab of the OAuth app that the live server uses and finds the connector under **Connectors**. Clicking **Test sign-in** on the connector's row opens the test page as his own Console account. For the contractor, he selects **Copy test link** from the row's menu, and she opens the link as her account.